`agent_identity.wag.authorization_servers` lists the authorization servers for workload authorization grants (beta, per-agent OAuth tokens) in the self-hosted Claude Managed Agents settings file. Each entry has an `issuer`, a `client_id` if that authorization server requires a client, and a `urls` list. With Keycloak, `urls` lists only one MCP server's full URL.

```yaml
agent_identity:
  # Keep your own issuer and signing key settings here
  wag:
    authorization_servers:
      - issuer: https://login.example.com
        # client_id: cma-deployment-1  # If it requires a client
        urls:
          - https://mcp.example.com/tickets
```